Hoping to skip the address inventory, a developer on a bird-identification app plans to trust one enormous block of the internet, written as a `/4`, so that every server he might rent can call the Claude API.

IP allowlisting (beta) doesn't allow an entry that wide. The feature limits an organization's covered requests to listed addresses, and each entry must take one of two forms:

- A single IPv4 or IPv6 address, such as `203.0.113.5`
- A CIDR range, meaning an address plus a prefix length, such as `203.0.113.0/24` for IPv4 or `2001:db8::/32` for IPv6

The broadest permitted range is `/8` for IPv4 and `/32` for IPv6. A `/4` is broader than `/8`, so he needs to list the actual public ranges of his servers. A `/24` falls within the limit.